What a user should do after a failed Claude API stream depends on the failure, so Python code wraps the whole streaming block in `try` and separates the cases. A lost connection calls for a retry and is caught as `anthropic.APIConnectionError`. Rate limiting calls for a wait first and is caught as `anthropic.RateLimitError`. Remaining API errors are shown with their status code by catching `anthropic.APIStatusError` last.

```python
try:
    with client.messages.stream(
        model="claude-opus-5-6",
        max_tokens=64000,
        messages=[{"role": "user", "content": "Plan a picnic menu"}]
    ) as stream:
        message = stream.get_final_message()
except anthropic.APIConnectionError:
    print("The connection dropped; try again.")
except anthropic.RateLimitError:
    print("Rate limit reached; wait, then try again.")
except anthropic.APIStatusError as e:
    print(f"Request failed with status {e.status_code}")
```